An IT administrator at a logistics company wants an internal dashboard showing every employee's Zoom account and every meeting, not only his own. The permissions an app requests from Zoom are called scopes, and the Zoom plugin's authentication guide, in Anthropic's knowledge-work-plugins repository, lists a separate group of admin scopes for this wider reach. Each carries an `:admin` suffix:

- `user:read:admin` reads all users.
- `user:write:admin` manages all users.
- `meeting:read:admin` reads all meetings.
- `account:read:admin` reads account settings.

The contrast with the common scopes shows what the suffix adds: the guide describes `user:read` as reading a user profile, while `user:read:admin` reads all users. For a dashboard that only displays people and meetings, `user:read:admin` and `meeting:read:admin` match the need. `user:write:admin` is the one for managing users.